`output_format=Model`, the helper argument that takes a model class, is unchanged in version 1.x of the `anthropic` Python SDK. The raw dict form is a different case and is affected by the upgrade from 0.x.

```python
output_format=Model    # helper argument: unchanged
output_format={...}    # raw dict: affected by the upgrade
```

Since one search for `output_format` returns both, the matches are sorted by the kind of value before any of them is edited.